**`config/tunnel-client.yaml`: reference client config for an MCP tunnel**

`config/tunnel-client.yaml` configures the tunnel client of a Claude Enterprise MCP tunnel on Docker Compose. It gives the tunnel ID, the connect token's file, the proxy's URL, a drain timeout, and the route names.

```yaml
relay:
  tunnel_id: ${TUNNEL_ID}
  token_file: /etc/tunnel-client/connect-token
proxy:
  url: http://mcp-proxy:8080
  allow_non_loopback: true
drain_timeout: 60s
servers:
  - name: docs
  - name: search
```

Keep `${TUNNEL_ID}` exactly as shown, without substituting your ID. Replace `docs` and `search` with your routes. After writing this file and the proxy's `config/mcp-proxy.yaml`, set permissions on both:

```bash
chmod 644 config/*.yaml
```